Whether a plugin that grows the tool list mid-conversation harms results is an empirical question. On Claude API models with preserved thinking, including Sonnet 5.5+, such an edit invalidates later `thinking` blocks, and `drop_block` discards them. To size the effect, run the eval on the unchanged harness with that setting, then attach the `input_transformations` recorded for each response to the score and token usage of its conversation. Conversations that lost reasoning can then be examined for lower scores or higher token use, with a magnitude. The three-arm protocol performs this join in Arm 2.